**`task_budget.total` has a floor of 20,000 tokens**

`task_budget.total` is the token count for a full agentic loop under the beta task budgets feature of the Claude Messages API (`task-budgets-2026-03-13` header). The lowest accepted value is 20,000, and anything smaller returns a 400 error. The floor is identical on every model that supports task budgets, from Claude Haiku 5.5 to Claude Opus 5.6. Java and PHP name the field `taskBudget.total`, while C# and Go name it `TaskBudget.Total`. The smallest valid setting looks like this:

```json
{"output_config": {"task_budget": {"type": "tokens", "total": 20000}}}
```